**`Bash(...)` and `PowerShell(...)` permission rules**

A `Bash(...)` permission rule in Claude Code matches shell commands by pattern, and it covers two tools: Bash and Monitor. A `PowerShell(...)` rule also uses command pattern matching, and the tool it covers is PowerShell.

```
Bash(npm run *)
PowerShell(Get-ChildItem *)
```

The first rule above governs matching commands run through either Bash or Monitor. The second governs matching commands run through the PowerShell tool.